`listing-issues` is a skill in Amazon Selling Partner, the beta Claude marketplace plugin for Amazon Seller Central accounts. As described on the plugin's page, it fixes listing problems that surface as reported issues on a listing: missing or invalid attributes, and suppressions tied to an issue. The skill reads the listing's issues, including their severity and enforcement, and prioritizes them.